**Q: Will adding `> /dev/null` to `ant beta:sessions:events send` throw away the agent's answer? I'm nervous about silencing the wrong thing in my Claude Managed Agents script.**

It discards only what the send command itself prints. In the stream-before-send pattern, the agent's reply reaches you as `agent.message` events on the stream you opened earlier with `ant beta:sessions:events stream`, and this redirect does not touch that stream. A kickoff message sent as a YAML heredoc looks like this:

```sh
ant beta:sessions:events send --session-id "$SID" > /dev/null <<'YAML'
events:
  - type: user.message
    content:
      - type: text
        text: Describe the project layout
YAML
```

The body is an `events:` list. Its entry has `type: user.message` and a `content` list, whose item has `type: text` and your prompt as the `text` value. `$SID` holds the session ID.